Four to six paragraphs in a .md file is the target for the manifesto that comes before a p5.js artwork. Claude is told to fill those paragraphs with poetic computational philosophy and not to repeat its points. Because the next Claude turns the text into an algorithm, the writing has to leave that interpreter creative freedom. One theme is meant to recur: the finished algorithm must feel meticulously crafted, the product of a top expert in computational aesthetics. These instructions for the "algorithmic philosophy" come from algorithmic-art, a skill in Anthropic's anthropics/skills repository.